**Q: We've sent Klaviyo emails for years and are now adding texts. A colleague says the Klaviyo Skills – Automations.app plugin plans both together but won't treat email permission as SMS permission. True?**

Your colleague has it right. The plugin, listed in the Claude plugin marketplace, includes a skill called `klaviyo-email-and-sms-coordination`. Its listing says the skill plans coordinated Klaviyo email and SMS touches "without treating channel permissions or frequency controls as interchangeable." So the two channels are planned together, but a permission for email is not taken as a permission for SMS, or the reverse. The same separation applies to frequency controls, the limits on how often messages go out.